**After I leave comments on a code map from the Playground plugin, what does the text I copy back to Claude look like?**

It combines system context with your comments. Under the code map template of the playground skill in Anthropic's claude-plugins-official repository, the prompt opens by naming the project's architecture and the visible layers, then lists feedback for each component under its name and file path. Only comments the user added are included, and the visible layers are mentioned when the map is not showing the full system. Here is the opening of the template's example:

```
This is the [PROJECT NAME] architecture, focusing on the [visible layers].

Feedback on specific components:

**API Client** (src/api/client.ts):
I want to add retry logic with exponential backoff here.
```